Usually a Slack channel must have Claude off before the Claude Tag API removes it, but one category of organization is exempt because the API doesn't let it turn Claude off. That category is organizations with a restricted compliance configuration, such as zero data retention. The exemption has limits: a group direct message, or a channel holding certain owner-managed settings like a restricted runner pool, returns `400` with no `error_code` for any organization, whether Claude is on or off. The API is a beta for Claude Enterprise organizations only.